**Where in the API request do I put my sandbox's address?** *I've added the computer use toolset and can't find a host or URL field.*

The request doesn't need an address, because Claude never connects directly to the computer use sandbox. The declaration is only `{"type": "computer_toolset_20260801"}` in the `tools` array, and your application sits between Claude and the desktop. It does four jobs, in this sequence:

1. It receives Claude's tool use requests.
2. It translates them into actions in your computing environment.
3. It captures the results, such as screenshots and command outputs.
4. It returns those results to Claude.

If Claude requests a `screenshot`, for example, your code reads the `tool_use` block, captures the screen, and sends the image back in a `tool_result` block.